Customer-inquiry-intake, a skill in the Claude for Manufacturing plugin, has Claude read a customer's drawing callout by callout: every dimension and tolerance with its view and zone, the datums as the drawing identifies them, and every key characteristic by its label. Each `specs` entry records a `reading_basis` of `printed_callout`, `general_note`, `from_text` or `unreadable_flagged`. Applying the drawing's stated general tolerance to a feature that has no callout counts as reading, provided the note is cited beside the feature. Assigning a tolerance from what is typical is never done.